The Kane CLI Agent Tests plugin in the Claude marketplace includes five skills: `kane-failure-triage`, `kane-pr-evidence`, `kane-write-e2e`, `run-kane-tests` and `scaffold-agent-tests`. Three of the names begin with `kane-`. Each skill's description in the plugin's listing opens with the words "Use only when the user asks," followed by the kind of request that the skill is meant for.